**Q: How do I record that a user never answered an `AskUserQuestion` prompt? TypeScript Agent SDK.**

Use the `unanswered` field inside `annotations`. In `AskUserQuestionOutput`, `annotations` is an optional record whose entries can hold `preview`, `notes` and `unanswered`. When your app sets `unanswered`, pick the value that matches what the user did:

- `skipped` means the user skipped the question.
- `replied_in_chat` means they sent a chat message instead.
- `dismissed` means they closed the question.

The field's shape in the type is:

```typescript
annotations?: Record<string, {
  preview?: string;
  notes?: string;
  unanswered?: "skipped" | "replied_in_chat" | "dismissed";
}>;
```